# Design Review: An Application That Uses Third-Party MCP Servers

**Proposal under review.** A developer wants an application to connect to third-party Model Context Protocol (MCP) servers that already exist. The draft copies the structure of the CLI chatbot from the Claude Academy course "Claude with Amazon Bedrock", so it lists three pieces of work: an MCP client, an MCP server and a document store.

**Comment 1: the scope is larger than the goal.** Connecting to existing third-party MCP servers is the case for building an MCP client. Real-world projects typically take on either the client or the server, not both, and nothing in this proposal calls for a new server.

**Comment 2: the three pieces come from a teaching project.** In the course chatbot, the MCP client handles user interaction and the chat interface, the MCP server provides tools for document operations, and the storage is an in-memory collection of various file types. The client and server share one codebase purely for educational purposes, so that learners can watch them interact.

**Comment 3: part of the course layout matches this goal.** In that architecture, the application's own server holds the MCP client, and the client communicates in both directions with a separate MCP server whose tools read and update documents. This proposal needs the client half of that picture, with third-party servers at the other end of the connection.

**Requested change.** Remove the MCP server and the in-memory document store from the plan, and scope the work to the MCP client.